**Q: I keep our shared subagent instructions in a file, and for one run I wanted to add an extra sentence inline as well. I assumed Claude Code would join the two. Why does it error out?**

Claude Code doesn't accept the two flags together. It takes either `--append-subagent-system-prompt` or its file counterpart `--append-subagent-system-prompt-file`, but only one per command. Passing both produces this command-line error:

```
Error: Cannot use both --append-subagent-system-prompt and --append-subagent-system-prompt-file. Please use only one.
```

Put all the text in one place. You can add the extra sentence to the file and pass only `--append-subagent-system-prompt-file`, or drop the file flag and supply the full text through `--append-subagent-system-prompt`. If a wrapper script or alias builds your `claude` command, check whether it already adds one of these flags.